Every night, a scheduled job at a genealogy-research site sends the same few prompts to Claude and compares the response shapes with yesterday's. Ingrid Larsen built it as her way of finding out whether an experimental capability she depends on has changed.

There is a direct channel for that news: updates to Claude API beta features are announced in the Claude Platform release notes. A beta is an experimental feature enabled by name through the `anthropic-beta` header or the SDK's `betas` parameter, before it becomes part of the standard API.

Following those notes matters because betas can move. They may have breaking changes with notice, be deprecated or removed, carry different rate limits or pricing, and be unavailable in some regions.

Ingrid lists the beta names in her code, such as `context-management-2025-06-27` for context editing, and checks the release notes for those features as a recurring team task.